How far does a delete extend into the cloud sessions behind a claude.ai chat? Removing the chat takes the sessions started for it and stops there, leaving any sessions that those sessions went on to start. Removing only the file extends less far, since a copy sitting in the chat's cloud session is unaffected. For Claude Enterprise organizations using the Compliance API, the first operation is Delete chat and the second is Delete file, and both require the `delete:compliance_user_data` scope.